Volunteers at a community choir sometimes remove recorded Zoom rehearsals by accident, and the member who maintains the choir's little admin app wants an undo feature. Zoom Cloud Recording has two recovery endpoints, and each is paired with its own granular OAuth scope, a permission name for one endpoint.

The granular scopes reference in the partner-built Zoom plugin, found in Anthropic's knowledge-work-plugins repository, lists `cloud_recording:update:recover_meeting_recordings` for "Recover meeting recordings" and `cloud_recording:update:recover_single_recording` for "Recover a single recording". Both use the `update` action. Each is also listed with `:admin` and `:master` variants:

```
cloud_recording:update:recover_meeting_recordings:admin
cloud_recording:update:recover_meeting_recordings:master
cloud_recording:update:recover_single_recording:admin
cloud_recording:update:recover_single_recording:master
```

To bring back a rehearsal's recordings he uses the meeting scope, and to bring back just one recording he uses the single-recording scope.